# Briefing: Chat Features Covered by the Zoom Plugin's Windows Example

**Subject.** The Zoom plugin is a partner-built Claude plugin in the GitHub repository anthropics/knowledge-work-plugins. Its purpose is planning, building and debugging Zoom integrations. The file `skills/meeting-sdk/windows/examples/chat.md`, part of its meeting-sdk skill, is a C++ example for Windows on sending and receiving meeting chat messages with the Zoom Meeting SDK.

**Prerequisites.** An app that uses meeting chat must include `<meeting_service_interface.h>` and `<meeting_service_components/meeting_chat_interface.h>`.

**Scope of the API.** The example states that chat is provided through `IMeetingChatController`. It lists sending to all participants or specific users, receiving incoming messages, rich text formatting (bold, italic, links, colors), file transfers and threaded conversations.

**Sending and receiving.** The controller's `GetChatMessageBuilder()` returns an `IChatMsgInfoBuilder`, and `SendChatMsgTo(IChatMsgInfo*)` sends a message. `SetEvent(IMeetingChatCtrlEvent*)` registers the listener that receives chat events. The controller also exposes `GetChatStatus()`.

**File transfers.** The listener interface reports these through `onFileSendStart(ISDKFileSender* sender)`, `onFileReceived(ISDKFileReceiver* receiver)` and `onFileTransferProgress(SDKFileTransferInfo* info)`.

**Threads.** To find out whether an incoming message is a threaded reply, the example asks the message object, an `IChatMsgInfo` named `chatMsg`, for its thread ID. It treats the message as threaded only when the ID is neither null nor empty:

```cpp
const zchar_t* threadId = chatMsg->GetThreadID();
if (threadId && wcslen(threadId) > 0) {
    std::wcout << L"  Thread ID: " << threadId << std::endl;
}
```